Tab 1 of a workbook built with the datapack-builder skill (Investment Banking plugin, anthropics/financial-services repository) is the Executive Summary. Its purpose is a one-page overview for busy executives. The skill lists five contents for it: a company overview of 2-3 sentences on the business model, 3-5 bullet points of key investment highlights, a financial snapshot table, a transaction overview if applicable, and prominently displayed key metrics. The snapshot table shows Revenue, EBITDA (earnings before interest, taxes, depreciation and amortization) and Growth for the last 3 years plus projections.